**Where does Claude's small business plugin get its rules for answering customer emails?**

The rules come from the inbox-manager skill in Anthropic's Small Business plugin, which lives in the GitHub repository anthropics/knowledge-work-plugins. That skill includes a reference file, `reference/reply_drafting.md`, that tells Claude how to draft email replies. Those drafts go out under the business owner's name. The file covers rules that apply to every draft, patterns for particular kinds of email, a list of lines never to write, and what to do when the owner edits a draft.